Whichever model an agent uses in Claude Managed Agents, whether `claude-opus-5-6` or `claude-haiku-5-5`, the mechanism that controls which tool calls can run has the same release status: beta. The Managed Agents API also keeps that mechanism always on, and a toolset created without an explicit setting receives a default. Permission policies are the feature in question, covering the agent toolset, MCP toolsets and custom tools.